Coaches using a running-training app receive a weekly review of each athlete. The developer wants the narrative part to read as continuous paragraphs, the way a coach would write to a runner, and is looking for a short instruction that signals this to Claude.

An XML format indicator fits. It is a tag whose name describes the format wanted, and the prompt tells Claude to write the relevant content inside that tag. This is one of the particularly effective ways to steer output formatting on current Claude models, including Claude 4.6 and later models and Claude Haiku 4.5. The app's prompt to the Claude API could read:

```text
Review this athlete's training week. Write the prose sections of your response in
<smoothly_flowing_prose_paragraphs> tags.
```

The tag name, `smoothly_flowing_prose_paragraphs`, states the style, and the instruction applies it to the prose sections of the response.